**Already set up for project tag reporting?**

If an eligible Claude Enterprise organization has completed the prerequisites for a report by project tag, meaning it has access, a tag key and an Analytics API key, those same items carry over to the beta Usage and Cost Analytics API report that also counts tagged chats and sessions. Having no tagged projects isn't a blocker, because they are optional for a report with chat and session tags.